While tidying her plugin before publishing, Amara notices that one command still carries the throwaway one-line summary she typed during prototyping. A stranger browsing the marketplace would have no idea what it does.

The marketplace guide in the plugin-dev plugin's command-development skill treats this as a matter of command discovery. A Claude Code slash command is a Markdown file with optional YAML frontmatter, and the `description` field in that frontmatter should be descriptive. The guide's good example is:

```markdown
---
description: Review pull request with security and quality checks
---
```

Its bad example, labelled a vague description, is:

```markdown
---
description: Do the thing
---
```

The first line names the action, the thing acted on and the kinds of checks performed, while the second names nothing. Amara should rewrite her placeholder so that it states the command's job just as specifically.